**`url_sources.user_input`**

`user_input` is a read-only block of the web_fetch tool configuration in the Anthropic Terraform provider's `anthropic_beta_agents` data source. It states whether URLs in the text of user messages may be fetched, and a null value, meaning not set, allows them. Just two nested variants exist, `all` and `none`, and neither has attributes. The sibling block `server_tool_results`, which covers web_search and web_fetch results, also offers `except` and `only`, but `user_input` has no such variants.

```
items.tools.agent_toolset_20260401.configs.web_fetch.url_sources.user_input
  all
  none
```